Resumable Messages, a beta feature of the Claude Messages API (header `resumption-2026-10-08`), lets one turn extend over several requests. The first request can pause at `max_tokens` or the server timeout, and a resuming request carries the same turn forward. In a stream, each response numbers its blocks from `index` 0, so the blocks of every response are built separately. How the requests of a turn are billed is explained on Anthropic's dedicated Resumable Messages pricing page.